Felix keeps a deployment skill in his team's repository. It declares hooks as well as an `allowed-tools` list. His company's Claude Code policy permits hooks from plugins only, so the skill's hooks have been kept out. After an update he notices that, when he uses the skill in his main conversation, its tool list is no longer granted either.

This is intended behavior from Claude Code 2.1.304, released October 19, 2026. Under a policy that allows hooks from plugins only, a skill used in the main conversation whose hooks are kept out no longer gets its `allowed-tools`. The change applies when all of those conditions hold: that policy is in force, the skill runs in the main conversation, and its hooks are excluded. Felix's skill meets all three, so the cause is the policy combined with the skill's hooks, and his `allowed-tools` list needs no debugging.